**Java backend here. `deployment_run.succeeded` gives me a run ID, but I need the session. And where's the error text when a run fails?**

Both answers live on the deployment run object. In Claude Managed Agents (webhooks in beta), the event's `data.id` is the run ID, so fetch that deployment run.

After `deployment_run.succeeded`, the run holds the ID of the session it created. The field is `session_id`, which the Java SDK names `sessionId`. PHP uses `sessionID`, while C# and Go use `SessionID`. Another way to follow the session's work is to subscribe to session events such as `session.status_idled` and `session.status_terminated`.

After `deployment_run.failed`, no session was created, and the fetched run supplies the error details.